A publisher converts long scanned equipment manuals into structured text with Claude Haiku 5.5 (`claude-haiku-5-5`). Some results run longer than a single response allows, so the developer splits each manual into pieces and glues the outputs back together.

The ceiling he keeps hitting is 128K output tokens, the limit on the synchronous Messages API. The Message Batches API offers more room: there, Claude Haiku 5.5 supports up to 300k output tokens when the request includes this beta header value:

```
output-300k-2026-03-24
```

Two conditions apply together. The work goes through the Message Batches API, and the beta header is present. The larger limit is a beta capability.

Moving the conversion to batches lets manuals whose output fits in 300k tokens finish without stitching. Batch API requests also carry a 50% discount on input and output.